**How long cached prompts last for Claude Code on Claude Platform on AWS**

Five minutes is the default time to live for the prompt cache when Claude Code sends requests through Claude Platform on AWS (Anthropic's API with AWS authentication and AWS Marketplace billing). No setup is needed to get it, because caching is on automatically. A user who wants cached content kept for an hour, and who accepts that writes to the 1-hour cache are charged at a higher rate by the API, requests that TTL with one environment variable:

```bash
export ENABLE_PROMPT_CACHING_1H=1
```